# Sample incident review: deployments archived by an Anthropic Terraform provider apply

This illustrative review follows a team that manages its Claude Platform agents and their deployments with the Anthropic Terraform provider.

**What happened.** An engineer wanted to retire an agent. The agent had deletion protection, a setting that must be off before a resource can be destroyed or replaced, so she set `deletion_protection = false` and applied that change alone, as required. Her next change added a new agent, pointed three deployments at it, and deleted the old agent's resource block, all in one apply. All three deployments ended up archived.

**Cause.** Destroying or replacing an agent permanently archives every deployment it has. By default Terraform destroys the old agent first, so the deployments were lost even though the same apply repointed them. Reviewers saw no warning because the plan doesn't show this effect.

**The sequence that keeps deployments.** The move takes two applies.

1. In the first, add the new agent's resource block, point each deployment's `agent` argument at it, change `version` wherever that argument sets one, and turn off deletion protection on the old agent.
2. Only after that apply succeeds, remove the old agent's resource block and apply again.

**Follow-up actions.**

- After any replacement of a protected resource, set `deletion_protection = true` again and apply.
- Add `lifecycle { prevent_destroy = true }` to anything that a mistaken plan must never archive.
- When a resource only needs a new address, use a `moved` block.
- When Terraform should stop managing a resource without archiving it, use a `removed` block containing `lifecycle { destroy = false }`.